Picture a table on a whiteboard at a company that writes product descriptions for a fashion retailer: Claude model tiers as rows, most capable on top, and effort levels as columns, low on the left. The engineer wants the cheapest cell that meets the quality floor and needs a first cell to test.

The staircase walk enters at the top-left corner, the highest cost-plausible new-generation tier at low effort. "Cost-plausible" means the tier was not screened out as unable to compete on cost.

Only this corner makes each result unambiguous. A pass drops the rest of the row, since higher effort costs more, and the walk steps down a tier. A fail presumes that lower tiers also fail at that effort, and the walk steps right. From the bottom-left corner, a fail leaves two uphill directions, a stronger tier or more effort, with no way to choose without probing both.